A skill file that never shows up in the agent's list at the start of a Claude Managed Agents session may be in the wrong place. `.claude/skills/SKILL.md` has no directory of its own, `.claude/skills/a/b/SKILL.md` is one level too deep, and `skills/<name>/SKILL.md` is missing `.claude`, so none of them is announced. The accepted path, at the root of the mounted GitHub repository, is `.claude/skills/<name>/SKILL.md`. This is the layout rule of the repository skill scanner, which operates in the beta on Anthropic-hosted (`anthropic_cloud`) environments.